`$.model.complete` and `$.process.run` each need a stub in a Claude Code mod test, a hook registered with `on` that returns `{ value }` in Claude Code's place. The model stub's value holds `isAnswered`, `text`, and `usage`. The process stub's value holds `exitCode`, `stdout`, and `stderr`, and it can read the argument list from `e.argv` and `cwd` and `timeoutMs` from `e.init`. Replace each `'...'` with your own text.

```typescript
const usage = { input_tokens: 10, output_tokens: 5, cache_read_input_tokens: 0, cache_creation_input_tokens: 0 }
on('model.complete', () => ({ value: { isAnswered: true, text: '...', usage } }))
on('process.run', ($, e) => ({ value: { exitCode: 0, stdout: '...', stderr: '' } }))
```